A startup's ML engineer reaches her model provider through an endpoint running on her laptop. When she opens a session on a remote GPU server from Claude Desktop, she gets "SSH sessions can't use your model provider settings".

In an SSH remote session, Claude Code runs on the host and needs an inference credential that works there. The card's details name one of two causes. Hers is that the inference endpoint is on the device itself, so the app has to be pointed at an endpoint that the host can reach.

The other cause is a refused credential kind, fixed by switching to a kind that works on a remote host; for an Amazon Bedrock named profile, check its requirements. With `claudeCodeProcessWrapperEnabled` on and a Linux or macOS host naming no launcher, that refusal appears as `Your organization's launcher isn't set up on <host>` instead.